sysVI, short for System Variational Inference, is an extension of scVI. The sysVI reference in the scvi-tools skill of Anthropic's bio-research plugin lists three situations that it is meant for. The first is very strong batch effects, as when data come from different technologies. The second is when standard scVI over-corrects biological signal. The third is a need to separate "system" effects, meaning technology, study or lab effects, from biological variation.